**Q: We ran a pilot of the Claude Office add-in with its own manifest ID, and production has a different one. Both load `https://pivot.claude.ai`. Am I right that they end up sharing the same chat storage?**

Yes, they share one store. The add-in's data is kept in the embedded browser that Office opens, and that browser keys storage on the page's origin (`scheme://host:port`) instead of on the manifest's `<Id>`. The add-in ID appears nowhere in the storage path.

Anthropic's `claude-for-msft-365-install` plugin gives this exact case as a way to see the behavior directly: a pilot manifest and a production manifest with different `<Id>`s that both point at `https://pivot.claude.ai` use a single store, because their origin is the same.